**335,279 tokens down to 169,164**

A research agent reviewing model organisms for aging research reached a peak of 335,279 tokens when nothing managed its context. The identical task, run again with a single summarization of its history, never exceeded 169,164 tokens. Those figures come from a Claude Cookbook tutorial dated March 20, 2026, and the difference came from compaction in the Claude API, enabled with the `compact-2026-01-12` beta and this Python configuration:

```python
context_management = {
    "edits": [
        {
            "type": "compact_20260112",
            "trigger": {"type": "input_tokens", "value": 180_000},
        }
    ]
}
```